**`passthrough` rollout and conversations already in progress**

A `passthrough` user profile ID counts as a mid-conversation switch when it first reaches a conversation that began without it. The profile type covers a company that buys API access from you. For that customer's ongoing Claude API conversations, three things can follow: earlier thinking blocks get dropped, token counts leave those blocks out, and continuing a message thread returns `404`, after which the SDK thread helper replays the conversation in a new thread. Expect these effects and send the ID anyway.